**`/claude-for-msft-365-install:export-data`**

`/claude-for-msft-365-install:export-data` exports a copy of a user's chat history, skills and MCP registrations from the Claude Office add-in. The command is also the reference for two related details: the exact on-disk paths of the data, and what to check when history looks missing. It is part of `claude-for-msft-365-install`, Anthropic's admin plugin in the `anthropics/financial-services` repository.